**Q: If I list hosts under `network` in my Claude Code plugin's manifest, the plugin is restricted to those domains, correct?**

No. The `network` object in `.claude-plugin/plugin.json` only declares which hosts your plugin reaches. Listing a host doesn't grant access to it, and leaving a host out doesn't block it. The declared hosts appear in the output of `claude plugin validate`.

Write the entries in the same syntax as `sandbox.network.allowedDomains`:

```json
{
  "name": "deploy-tools",
  "network": { "hosts": ["api.example.com"] }
}
```

Sharing that syntax doesn't make the field an allowlist. The `network` field requires Claude Code v2.1.328 or later.